**Getting Zoom Video SDK raw audio callbacks to fire**

If a Windows application on the Zoom Video SDK never receives raw audio callbacks such as `onMixedAudioRawDataReceived`, the Zoom plugin's raw audio capture guide traces the problem to an audio connection that was never made. The remedy it prescribes is a single line placed inside the `onSessionJoin()` callback, which connects audio through `getAudioHelper()`. The guide files this case under the heading "No Audio Callbacks".

```cpp
sdk->getAudioHelper()->startAudio();
```